An endpoint administrator at a publishing house keeps a spreadsheet of every Claude Desktop setting that his team might deploy, with a column for those still labeled Beta. He prefers to wait on anything in that column, and the row about checking skills for security problems has sat there for a while.

That row is `skillScanningEnabled`, the managed configuration key for skill scanning. In Claude Desktop v18.19841.1 (2026-12-01), the key stopped being marked Beta, so he can clear the label in his spreadsheet and consider it with the other regular keys.

The release left the key's default unchanged. Devices where nobody ever set `skillScanningEnabled` kept the same default after updating to v18.19841.1. If he wants a particular value, he sets the key explicitly in the configuration that he deploys.